**Q: My team worries that we'll wear users out with too many messages across channels. A colleague told me the Knock plugin for Claude has a strategy skill that takes fatigue into account. True?**

Your colleague is correct. The knock-product-messaging-strategy skill in the Knock plugin is for designing a cross-channel product messaging system that drives activation, engagement and retention while controlling fatigue. Keeping fatigue under control is part of the skill's stated purpose. The uses listed for it on the Claude plugin marketplace include planning lifecycle messaging and auditing notification strategy, so it applies both to a new plan and to a review of the one you have.